**When does a tool added with `#add_tools` take effect?**

*Experienced with the Anthropic Ruby SDK. On the beta tool runner, I add a new `Anthropic::BaseTool` whose name matches an existing tool, while handling a message in which Claude already called that name. Old implementation or new?*

The new one runs. With the `inline-tools-2026-09-15` beta, which you pass in `betas:` yourself, an `Anthropic::BaseTool` given to `#add_tools` replaces a tool of the same name straight away, so a call already made in the message you're handling executes the replacement.

More generally, `#add_tools` takes one or more of the things `tools:` holds and always sends the whole definition. An added `Anthropic::BaseTool` can be called from the request that carries its definition.

```ruby
find_free_slots = FindFreeSlots.new
runner.each_message do |message|
  runner.add_tools(find_free_slots) if calendar.just_connected?
end
```